The Python SDK's beta `delete` method on `client.beta.organization.spend_limits` removes one Claude Enterprise member's per-user spend limit override. Afterward the member falls back to any seat-tier, group, or organization default that they inherit. The argument is the `spl_` ID of the spend limit, and the response repeats it as `id`. The underlying request is `DELETE /v1/organizations/spend_limits/{spend_limit_id}`, which needs the `write:spend_limits` scope and cannot delete the inherited default rows.

```python
client = anthropic.Anthropic()

deleted_spend_limit = client.beta.organization.spend_limits.delete(
    "spl_01RsTuVwXyZaBcDeFgHiJk"
)

print(f"id: {deleted_spend_limit.id}")
```